While browsing the Claude plugin marketplace, a board game illustrator sees a plugin whose name suggests pictures produced by an AI image model. He needs a geometric pattern for the backs of his cards and wonders whether a model of that kind would be drawing it.

The plugin is Image Generator, made by MegaScenes, and its listing answers him directly: "Pattern tiles composed without a generative media model." The tiles come from assembly instead. Image Generator puts each modular pattern tile together from explicit shapes, repetitions, layout and palette, and saves it in the user's MegaScenes library. For his card backs, the illustrator would therefore be working with stated shapes, how they repeat, how they are arranged and which colors they use. No generative media model takes part in composing the tile, despite what the plugin's name led him to expect.